**Can a platform put its EFS bucket in a separate storage account?**

A platform that wants its system prompt and tool definitions kept in its transcripts should avoid doing so. Under Enterprise Frontier Safeguards (EFS) on Amazon Bedrock, those two parts can be left out when a bucket held by the platform sits in any AWS account other than the one sending the traffic. A company serving Claude to end customers, and holding the S3 bucket on their behalf, should therefore create that bucket in the same AWS account that makes the requests.